The email invitations setting for Claude artifacts (beta), which an owner controls on Team and Enterprise plans in Organization settings > Artifacts, affects people who were already invited. Once an owner turns it off, invitees can't open the artifact until it is turned back on. Accepted invitations aren't deleted, and pending ones still expire 30 days after they were sent. On Enterprise plans, colleagues invited at a domain your company has verified keep access while they're signed in to another organization under your parent organization and "Email invitations within your parent organization" is on.